Each morning, the office coordinator at a heating repair firm has a list of service calls and several technicians scattered across town. She has been guessing who is nearest by looking at a map, and traffic patterns make those guesses unreliable. Mapbox's listing for the Mapbox connector in the Claude marketplace names a dispatch dashboard as something users can build. It puts technicians and today's jobs on one map, assigns each job to whoever can actually get there fastest by real drive time, and draws every route. Because the assignment is based on drive time, a technician who looks close on the map is not chosen unless that person can arrive soonest. She would describe the dashboard to Claude, which builds it with live Mapbox data.